Opening platform.claude.com/settings/privacy takes a Claude Console Admin to the page called Data retention. An Admin who needs to turn thumbs up / thumbs down feedback to Anthropic on or off for the organization's members starts at this address, because the feedback switch is on that page. The address uses the word "privacy", while the name to look for is Data retention.